Auditing several Claude Enterprise organizations under one parent with a single key covers two APIs to different extents. Compliance API reads work for every linked organization, while Plugins API reads work only for those linked organizations with access to the Plugins API. This describes an Enterprise Admin API key that holds `read:org_audit` and reaches all linked organizations; newly created audit keys are confined to their own organization.